**Am I right that the command checks in auto mode can add to the bill and eat into the limits when running pr-review-crew?**

That's right, in one case. The claude-quickstarts pull request review crew runs in auto mode, a permission mode in which commands get checked. The check happens either on the server or through Claude Code's own classifier.

Where Claude Code checks commands with its own classifier instead of on the server, those requests are billed. They count toward the cost in the crew's comment and toward the caps, so a step can reach its limit sooner. In the authors' one auto mode run of the default setup, the classifier added about $0.74 a pull request. Where the server checks, it's free.